The policy-starter skill in Anthropic's ai-governance-legal plugin (claude-for-legal repository) builds its draft AI policy from six parts of the practice profile, the team's `CLAUDE.md` file. `## Company profile` gives the AI role (Builder, Deployer or Both), regulatory footprint, external commitments and practice setting. `## Use case registry`, `## AI policy commitments`, `## Vendor AI governance` and `## Governance team and escalation` follow. `## Who's using this` records the lawyer or non-lawyer role, which governs the header and the "adopt this" framing.